**Four model types, four bug lists: a comparison from audit-xls**

The audit-xls skill in Anthropic's anthropics/financial-services repository (earnings-reviewer plugin) has Claude identify a workbook's model type during a whole-workbook audit. It lists specific bugs for four types: discounted cash flow (DCF), leveraged buyout (LBO), merger and 3-statement.

| Model type | Bugs listed |
|---|---|
| DCF | Discount rate applied to the wrong period (mid-year vs end-of-year); terminal value not discounted back; weighted average cost of capital (WACC) built on book rather than market values; free cash flow that includes interest expense when it should be unlevered; tax shield double-counted |
| LBO | Debt paydown that doesn't match cash sweep mechanics; payment-in-kind (PIK) interest not accruing to principal; management rollover not reflected in returns; exit multiple applied to the wrong EBITDA, last twelve months (LTM) vs next twelve months (NTM); fees or expenses not deducted from Day 1 equity |
| Merger | Accretion/dilution on the wrong share count (pre- vs post-deal); synergies not phased in; purchase price allocation that doesn't balance; foregone interest on cash left out; transaction fees missing from sources & uses |
| 3-statement | Working capital changes with the wrong sign; depreciation that doesn't match the property, plant and equipment (PP&E) schedule; debt maturity schedule that doesn't match principal payments; dividends exceeding net income without explanation |

Some themes cross the rows. Fees appear twice: an LBO may fail to deduct them from Day 1 equity, and a merger model may omit them from sources & uses. Choosing the wrong version of an input appears in three lists: mid-year vs end-of-year discounting in a DCF, LTM vs NTM EBITDA in an LBO, and pre- vs post-deal shares in a merger. Debt repayment is tested against the cash sweep in an LBO and against the maturity schedule in a 3-statement model.